Reading back a property that you set with an enum case gives the case's value, not the case, in v1 of the Claude PHP SDK (Claude API version `2026-10-21`). The property types already declared values, although releases before v1 kept a passed case unchanged. The new behavior applies to `with()` and to setters like `withAllowedCallers()`, which continue to accept both forms.

```php
// The case goes in, and its value is kept
$tool = CodeExecutionTool20250825::with(allowedCallers: [AllowedCaller::DIRECT]);
```